**Terraform apply refusals on Google Cloud**

The Terraform apply that builds a customer-owned storage bucket for Enterprise Frontier Safeguards (beta) on Claude Platform can be refused by Google Cloud. Each case ends with applying again:

- A new project refuses a grant or the bucket: wait 10 minutes first.
- A grant to an Anthropic account or to Cloud Storage is refused: allow the accounts first.
- An organization policy refuses the key or the bucket: check your other policies first.

For a failure that has no documented fix, repeat the apply from the same folder with the same values.